**Pulling course sign-ups into a training dashboard**

Marisol coordinates staff learning at a retail company. Each month she emails managers to ask about course sign-ups, then pastes the replies into a slide. A developer on her floor offers to fetch the data with a short TypeScript job instead.

The job can use the Academy enrollments listing in the Anthropic TypeScript SDK, part of its beta organization API. The method is `client.beta.organization.academy.enrollments.list`. It has no positional ID and accepts only a parameters object:

```ts
const enrollments = await client.beta.organization.academy.enrollments.list({ ...params });
```

Under the hood, this is GET /v1/organizations/academy/enrollments. It lists the organization's Academy enrollments and returns a `BetaAcademyEnrollmentsPageCursor`. In the snippet, `client` is the SDK client and `params` stands for the request's parameters.